**Where does Lazy AI say it's heading, and what does it claim to have achieved so far?**

Both claims come from Peter Szalontay, Co-Founder & CEO of Lazy AI, in Anthropic's case study on the Claude-powered app-building platform. On what had been achieved, he said, "Today, we've made it possible for anyone to create and deploy full stack web applications." On direction, he named three areas: "We're leading the way towards more creative coding experiences, more powerful LLM abilities and community features that make building software fun for all." LLM here means large language model. These are the CEO's own statements about his company.